# Code review: MCP setup for a Claude Code runner on Amazon Bedrock

The change configures a runner, the process that executes Claude Code cloud sessions in a self-hosted environment (public beta, Team and Enterprise plans). This runner sends model requests to Amazon Bedrock. The author wants the `core` server ready for the first turn and wants to remove the `add_repo` tool of Claude Code Remote, the MCP server Anthropic's control plane attaches.

```dockerfile
RUN claude mcp add --scope user --transport http core https://mcp.example.com/mcp
```

**Comment 1.** As written, this HTTP server connects in the background. Before first taking the tool list, the session waits up to 5 seconds by default for HTTP or SSE entries with `alwaysLoad: true`, or for every server if `MCP_CONNECTION_NONBLOCKING=0` is in the runner's environment. `claude mcp add` offers no flag for `alwaysLoad`, so switch to `add-json`, which writes the key to `.claude.json`:

```dockerfile
RUN claude mcp add-json core '{"type":"http","url":"https://mcp.example.com/mcp","alwaysLoad":true}' --scope user
```

Expect slower initialization while the session waits. `MCP_CONNECT_TIMEOUT_MS` changes the 5-second default. If `core` tools are absent on later turns as well, check whether the server reached the session at all.

**Comment 2.** The description says `mcp__Claude_Code_Remote__add_repo` was denied in server-managed settings. The form, server rule plus two underscores plus tool name, is correct, but the server has three possible names and each needs its rule:

```json
{
  "permissions": {
    "deny": [
      "mcp__Claude_Code_Remote__add_repo",
      "mcp__claude-code-remote__add_repo",
      "mcp__bf7c680d-5fdc-5ef4-b4a0-abadb619bf0a__add_repo"
    ]
  }
}
```

**Comment 3.** Move the rules to `~/.claude/settings.json` on the runner. Server-managed settings normally apply with no runner change, but they don't reach sessions that use Amazon Bedrock or Google Cloud's Agent Platform, or Claude Tag channel sessions.